**When a cleanup script can't delete a Claude Tag domain entry**

A job that lists a Bundle's allow and block entries and then removes or rewrites each one can hit entries that refuse to change. The Claude Tag API (beta, Claude Enterprise organizations only) shows these entries in its responses but rejects updates and deletes of them with `400`. Checking each entry's `read_only` field first lets the job skip those where it is `true`. If the job attempts the change anyway, the error code in the response is `domain_read_only`.